**`messages.append({"role": "assistant", "content": response.content})` in a compacting loop**

This line closes each turn of the simplest Python chat loop for threshold compaction, the Claude API's beta feature that summarizes older context at a token trigger. It stores the whole content list, so a `compaction` block (the summary) joins the history with no extra code. Saving only the reply text would leave that block out.

```python
messages.append({"role": "user", "content": user_message})
response = client.beta.messages.create(
    betas=["compact-2026-01-12"],
    model="claude-opus-5-6",
    max_tokens=16000,
    messages=messages,
    context_management={
        "edits": [
            {
                "type": "compact_20260112",
                "trigger": {"type": "input_tokens", "value": 100000},
            }
        ]
    },
)
messages.append({"role": "assistant", "content": response.content})
```